Getting events out of Zoom Campaign SDK web content and into an iPhone app's native code takes a JavaScript bridge: scripts held in Swift strings, injected into the page, that call `postMessage` on handlers under `window.webkit.messageHandlers`. One such call looks like this:

```javascript
window.webkit.messageHandlers.support_handoff.postMessage(JSON.stringify(e.detail));
```

Worked examples of this approach appear in the partner-built Zoom plugin of Anthropic's knowledge-work-plugins GitHub repository, under the virtual-agent skill's iOS examples, in the file `js-bridge-patterns.md`.